A museum educator has two kinds of work on his desk. One is a handful of short wall captions that need translating and polishing. The other is a complete visitor guide saved as a file. He asks whether a single add-on for Claude can deal with both snippets and whole files.

The DeepL plugin for Claude has tools for each. Three of them work on text: `translate-text`, `rephrase-text`, and `correct-text`. These match the captions, since the plugin's listing says it can translate, rephrase or correct writing from chat. Another three concern documents: `upload-document`, `get-document-status`, and `download-document`. Those fit the visitor guide, because the listing says the plugin translates entire documents across 100+ languages. Together, the three text tools and three document tools make up six of the 14 tools that the DeepL listing names.